A build engineer runs Claude Code from a script and wants each run to be as minimal as possible. He wants no servers connected that he didn't ask for, no extra reminders passed to the model, and nothing left running behind the scenes.

The `--bare` flag covers this as of Claude Code 2.1.286:

```bash
claude --bare
```

That release changed `--bare` in three ways. It connects only the MCP servers named on the command line, so any server he needs has to be named there. It sends the model no system reminders. It starts no background tasks.

Slow commands are also affected. Under `--bare`, a shell command that reaches its timeout now stops instead of moving to the background. If his test suite runs past the timeout, it ends at that point and does not finish out of sight.